The `@JsonTypeName` annotation overrides tool name conversion in the Anthropic Java SDK. Without it, a tool is named after the simple name of its class in lowercase snake case, so `S3Upload` would be `s3upload`. With it, the SDK takes the annotation's value as written. The class below defines a tool called `s3_upload`.

```java
@JsonTypeName("s3_upload")
static class S3Upload {
    public String path;
}
```